Structured outputs, the Claude Platform feature that makes a response follow a JSON schema included in the request, are supported on seven Claude Opus models. The model IDs are `claude-opus-5-6`, `claude-opus-5-5`, `claude-opus-5`, `claude-opus-4-8`, `claude-opus-4-7`, `claude-opus-4-6` and `claude-opus-4-5-20251101`. The last of these IDs is written with its date suffix, `20251101`.